The Quran.ai plugin in the Claude marketplace does not require an account for study. Its listing states this in a single line: "Study works without an account". Quran.ai is described there as the official quran.com AI study companion from Quran Foundation, meant for any question about the Quran, and the account-free statement is made specifically about studying with it.